Ravi maintains a claims-handling agent on Opus 5.5 through the Claude API. One teammate wants the model to think harder for safety, another wants it to think less for speed, and Ravi needs evidence. The setting in dispute is effort, which determines how thorough the model is and defaults to medium on Opus 5.5.

The Claude Cookbook's latency eval, published November 2, 2026, measured both directions against medium. At low effort, median (p50) task latency fell by a significant 13%, with no significant change in 90th-percentile (p90) latency or accuracy. At high effort, p50 rose 7% and p90 rose 12%, both significant, and accuracy did not change significantly.

On those tasks, medium may have been more than was needed, and lowering effort could win back latency. Ravi's tasks may be harder, and a lower effort can pass an eval yet fail a harder request later, so he should test his own.